A stopwatch alone cannot prove that a Claude API application improved, because a faster reply may also be a worse one. Proof needs a second piece: a quality result from the project's eval, taken on the real workload, showing that answers held up while the wait dropped. A team without an eval can still collect timings, but those numbers are marked "quality not checked" and the changes are only proposed. This two-part standard is the first ground rule of the claude-api skill's `/claude-api latency-optimize` workflow.